During code review for a pet supply store's Claude connector, Lena notices that her colleague's check for account-only requests reads `req.body.method` directly. She asks what happens if the body is a list of messages instead of one.

The TypeScript example server for lazy authentication, where an MCP server answers `401` only when a protected tool is called without a valid token, handles both shapes. Its `callsProtectedTool` function treats the JSON-RPC body as a single message or an array, and returns true if any message has the method `tools/call` and a `params.name` string found in the `PROTECTED_TOOLS` set:

```ts
const PROTECTED_TOOLS = new Set(["get_my_orders"]);

function callsProtectedTool(body: unknown): boolean {
  const messages = Array.isArray(body) ? body : [body];
  for (const msg of messages) {
    if (
      msg &&
      typeof msg === "object" &&
      (msg as { method?: unknown }).method === "tools/call"
    ) {
      const name = (msg as { params?: { name?: unknown } }).params?.name;
      if (typeof name === "string" && PROTECTED_TOOLS.has(name)) {
        return true;
      }
    }
  }
  return false;
}
```